Sign-in to Rafael's inventory connector gets almost to the end. The user approves access and returns to Claude, and then the connection fails. His logs show `415 Unsupported Media Type` from the `/token` route of his authorization server, which passed every test he wrote using JSON bodies.

Claude doesn't send JSON there. Both the initial token exchange and later refresh requests use this content type, per RFC 6749 section 4.1.3:

```http
Content-Type: application/x-www-form-urlencoded
```

The `/token` endpoint behind a remote MCP server must accept it. Some web frameworks default to JSON-only body parsing, which is what produces the `415`. Rafael's fix is to register a form-urlencoded body parser for that endpoint. He leaves JSON parsing in place elsewhere, since dynamic client registration at `/register` uses `application/json`.